**Q: Team plan admin. Where's the toggle for Unified Claude?**

Go to Organization settings > Capabilities and turn on the setting named "Chat and Cowork unified." That setting enables Unified Claude, the feature that brings chat and Claude Cowork together in one conversation and is generally available on Claude Team plans. After it is on, members of the organization start conversations as a chat and stop choosing between chat and Claude Cowork. Note the timing as well: Anthropic's changelog says the setting turns on by default on December 1, 2026, unless an admin selects "Keep disabled" before then.